**ZDR and Claude Managed Agents: eligible or not? Does self-hosting change it?**

Claude Managed Agents (beta) is not eligible for Zero Data Retention, or ZDR. The single exception is self-hosted Managed Agents under Legacy ZDR. Both parts of that exception have to hold, so running your own sandboxes does not bring eligibility unless you are also under Legacy ZDR.

Sessions in Managed Agents are stateful resources, and a session's transcript persists until you delete it. If you want a transcript gone, you have to remove it yourself. Separately, when you self-host, conversation content and tool outputs that pass through your worker stay in your environment, and retaining or deleting that data falls to you.